A car rental company's IT developer is writing the README for a tool that inventories Claude's Slack configuration, and wants a "known blind spots" paragraph. The tool reads list endpoints of the Claude Tag API, a beta (header `experimental-claude-tag-2026-10-21`) open only to Claude Enterprise organizations.

Three kinds of object belong in that paragraph. First, List Bundles omits Bundles that Claude Tag manages, such as one it creates for a channel; a Bundle is a named set of access like connectors and repositories. Second, List Slack Channels returns only channels that are set up. Any other channel stores no settings and follows its workspace. Third, in a Slack Enterprise Grid, workspaces that aren't set up are missing, and claude.ai is where to check for them.

Reading every page of each paginated list is still required, but it won't surface these three groups.